Self-hosted sandboxes in Claude Managed Agents do not yet support vault `environment_variable` credentials, the cloud-environment feature that gives the agent's shell a placeholder and substitutes the real secret at egress. An API call or CLI command that needs a secret can instead go through a custom tool. The agent emits `agent.custom_tool_use`, and when the call is allowed, the orchestrator (your process reading the session's SSE stream) executes it with its own credentials and replies with `user.custom_tool_result`.